**Does editing a helper agent affect the agents that use it?**

It doesn't. Take a research agent at version 3 that a planning agent delegates to in the Claude Managed Agents beta. After the research agent is updated to version 4, the planning agent still hands work to version 3. Moving it forward takes a separate update on the planning agent, one that points its reference at version 4. That reference lives in the `predefined_agents` list of the planning agent's `subagents` or `workflows` setting.